**`_state.json.harness_paths`**

`_state.json.harness_paths` lists files that the eval scaffold's harness-integrity gate includes in its hash during `/claude-api hillclimb`, the tuning loop for Claude-powered apps. The gate is a check performed by the runner, which hashes these listed files together with its own file and any lockfile found next to it or in the directory it is run from. The result is compared with the hash most recently recorded by `--approve-harness`, and a mismatch makes the runner exit with code 2.